Three operations, three path templates and two tags make up the coverage that the Zoom plugin for Claude, in the anthropics/knowledge-work-plugins repository, records for one Zoom product area. A pair of operations falls under the Dashboards tag, covering meeting participants and webinar participants, and a single one falls under Video SDK Sessions, covering session users. All three use GET and list QoS summaries. That product area is the Zoom QSS API, inventoried in the plugin's `qss.md` reference.